Kenji, a DevOps engineer at a medical imaging startup, is filling in a change request. The change stops Claude Code from reporting usage to Anthropic across the company, and the form asks him to list side effects. He has written "none".

That answer needs correcting. His change sets `DISABLE_TELEMETRY` to `"1"` in the `env` block of Claude Code managed settings, which an organization deploys to its developers. Beyond ending telemetry, the variable switches off feature-flag fetching, so Claude Code stops retrieving feature flags for every developer the policy reaches.

A second entry belongs on the form as well: those developers' usage data stops flowing to the organization's analytics dashboard. If anyone on the team uses Remote Control, Kenji should also check the Remote Control requirements before the rollout.